The `ttl` field of `cache_control` sets an explicit time-to-live for a Claude API prompt cache entry. Giving it the value `"1h"` selects a 1-hour TTL in place of the 5-minute default. The field sits next to `type: "ephemeral"`, as in this TypeScript SDK request that marks a system prompt block:

```typescript
const response = await client.messages.create({
  model: "claude-opus-5-6",
  max_tokens: 16000,
  system: [
    {
      type: "text",
      text: "You are an expert on this large document...",
      cache_control: { type: "ephemeral", ttl: "1h" }, // 1 hour TTL
    },
  ],
  messages: [{ role: "user", content: "Summarize the key points" }],
});
```